Half of a climbing gym's guidance is on its public website, and the other half sits in a staff database with no web address. The developer of the gym's Claude assistant wants each answer to show a readable label and to point back to the right record.

Search result content blocks (`search_result`) in the Claude Messages API handle both collections. Once citations are enabled, every citation from a block carries the `source` and `title` that the developer supplied. `source` can be any stable string: a URL such as `https://docs.company.com/product-guide` or an internal identifier such as `kb://article-1234`. `title` is a descriptive title for the result.

```json
{
  "type": "search_result",
  "source": "kb://belay-check-17",
  "title": "Belay Test Checklist",
  "content": [
    {"type": "text", "text": "Check the harness buckle and the knot before each climb."}
  ],
  "citations": {"enabled": true}
}
```

The app can display `title` and use `source` to look up the record. Both fields are required.